**Keeping incomplete rows out of the results**

A successful test case with no `usage` data should never reach the results of a Claude app's eval. Placing the check ahead of the write guarantees that, as in this Python sketch, where `row`, `succeeded` and `results` are the script's own variables:

```python
required = ["usage", "cost_usd", "latency_s"]
absent = [name for name in required if name not in row]
if succeeded and absent:
    raise RuntimeError(f"not writing row, absent: {absent}")
results.append(row)
```

Substituting a default here would hide the defect behind a believable-looking value. Raising instead of recording is what makes a runner fail loud.